An engineering manager at a robotics firm has limited the team to two approved plugin catalogs. Then she notices a contractor starting Claude Code with a plugin that sits in a folder on his disk, loaded for that session through the `--plugin-dir` flag.

The setting that blocks this flag is `disableSideloadFlags`. It goes in managed settings, the policy delivered to every machine in the organization as server-managed settings, an MDM policy, or a `managed-settings.json` file:

```json
{
  "disableSideloadFlags": true
}
```

With the value set to `true`, Claude Code rejects the flag. Running `claude --plugin-dir ./x` exits with a message that names `disableSideloadFlags`, so the contractor can tell which policy stopped him. The manager sets this key next to her `strictKnownMarketplaces` allowlist, which governs the marketplace sources that people can add.